A paragraph that Dmitri deleted from his project's threat model last month is back, word for word. He maintains the service that Claude Security scans, and he suspects that someone rolled the document back instead of retyping it.

Rollbacks have their own activity type in the Claude Compliance API activity feed. When an earlier version of a scan project's knowledge document, such as its threat model, is written back as the document's newest version, the feed records `claude_security_knowledge_document_version_restored`, a `ClaudeSecurityKnowledgeDocumentVersionRestored` object. Dmitri queries it like this:

```http
GET /v1/compliance/activities?activity_types[]=claude_security_knowledge_document_version_restored
```

The activity carries `actor`, `memory_id` (the restored document, such as "mem_..."), `restored_from_memory_version_id`, `scan_project_id` and `workspace_id`. A result with his threat model's `memory_id` confirms the rollback, `actor` shows who did it, and `restored_from_memory_version_id` identifies the earlier version whose text came back.